**Seeing daily, weekly and monthly spend without a spend limit**

A developer who reaches Claude through a Claude apps gateway and has no spend limit can check what they have spent today, this week and this month from inside Claude Code. This arrived with Claude Code 2.1.319 and works only when the gateway itself runs that version or a newer one. The three amounts appear in the output of `/usage`.